Having an agent halted automatically by risk detection on a self-hosted Claude Managed Agents server carries a loss that can't be undone: the sandboxes of all its sessions end, and a later resume doesn't bring them back. A pause also stops all of the agent's running sessions and blocks new ones. If you accept those effects, open **More actions** on the **Risk detection** page in the console, switch on **Auto-pause**, and confirm the change.